**Showing one group a shorter model picker**

To have one group in Claude Enterprise see fewer models in its picker than the rest of the organization, an administrator assigns a subset of models to the group's custom role. Haiku models will still appear, as they can't be turned off. The same role can hold a maximum, model by model, on the effort its members select, meaning the work a model puts into each response, within any organization-wide cap. Only Custom roles accept such settings, which are the role-level limits on models and effort.